A foreign-key error hit an airline-meal supplier's database each time its scheduler cancelled a menu-costing job moments after launch. The table links every review's closing record to its opening record, and here the link was blank.

The jobs are outcomes in Claude Managed Agents (beta, `managed-agents-2026-04-01`): tasks that a grader scores against a rubric. Sending `user.interrupt` while an outcome is active produces a `span.outcome_evaluation_end` event with `result: "interrupted"`, even when grading had not begun. In that situation `outcome_evaluation_start_id` is an empty string rather than an event ID, so check it before using it as a key:

```python
# Python; event is the parsed span.outcome_evaluation_end
start_id = event["outcome_evaluation_start_id"] or None  # store NULL when empty
```

One case differs. If the session is paused at its session budget, the interrupt is accepted and ignored, and the outcome stays active.